Swapping an ASCII pet for a GIF character of one's own takes a single drag and drop. In the Claude desktop app, the Hardware Buddy window has a drop target that accepts a character pack folder. The folder is streamed to the stick over Bluetooth Low Energy, and the change to GIF mode happens live. To return to ASCII mode, use Settings → delete char. This is how GIF pets work on the claude-desktop-buddy device.